Evaluating type invariants and how well a design encapsulates its data falls under type design, one of six review areas in the PR Review Toolkit plugin on the Claude plugin marketplace. The agent assigned to judge invariants and encapsulation quality goes by the name Type Design Analyzer.